Setting a task budget, the beta Claude API control that a supported model sees and paces itself against (streaming required), involves choosing a size and a moment. For size, run the workload unbudgeted, record token spend per task, and adopt the 99th percentile as the initial value. Then test higher or lower values from that point. For timing, supply the budget a single time, on the task's first request. Altering it partway through the task invalidates the prompt cache.